The organization name, the default capability settings, and the organization-wide system prompt in a Claude Enterprise organization need the Owner role, even though they sit on the Organization and access page that a custom role can partly open. What a custom role can reach there is the IP allowlist, session settings, verified domains and domain memberships, organization merger requests, restrict organization creation, and single sign-on with its SSO/SAML, group mappings, and provisioning. The admin permission behind those sections is Identity & Access, at View or Manage.